Sprint planning at a newsroom's headline-suggestion tool gives two points to "use our own encryption key," on the estimate that it's a short script. The tech lead wonders whether anything outside the team's code could hold up the story.

Three organization-level conditions come before setting up a customer-managed encryption key (CMEK) with the Claude Platform Admin API. CMEK must be turned on for the organization. The Compliance API must be on. Anthropic must have approved the organization for Access Transparency. The last depends on Anthropic's approval, so the lead should confirm all three before scheduling the script.

The team also needs an access token with the `org:admin` scope, a key already created in AWS KMS, Google Cloud KMS or Azure Key Vault, and a workspace that retains data, ideally a new one. The create, validate and attach calls follow.